**The Hubs tag of the Zoom Events API**

Hubs is a five-operation tag in the Zoom Events API, according to the Events reference in the partner-built Zoom plugin of Anthropic's `knowledge-work-plugins` repository. It lists hubs, lists a hub's videos, and lists, creates and removes hub hosts:

```
GET    /zoom_events/hubs                             getHubList
GET    /zoom_events/hubs/{hubId}/hosts               gethubhostList
POST   /zoom_events/hubs/{hubId}/hosts               createHubHost
DELETE /zoom_events/hubs/{hubId}/hosts/{hostUserId}  deleteHubHost
GET    /zoom_events/hubs/{hubId}/videos              ListHubVideos
```